Making your own OpenTelemetry span contain a Claude API call in PHP takes a span that is active while the Anthropic PHP SDK runs and is cleaned up afterward. Calling `activate()` on the started span returns a scope. Cleanup belongs in `finally`, as `$scope->detach()` followed by `$span->end()`. The tracer that builds the span comes from the `OpenTelemetry\API\Globals` class.

```php
use OpenTelemetry\API\Globals;

$tracer = Globals::tracerProvider()->getTracer('my-service');
$span = $tracer->spanBuilder('summarize_issues')->startSpan();
$scope = $span->activate();

try {
    // call the Anthropic PHP SDK here
} finally {
    $scope->detach();
    $span->end();
}
```